`dmPolicy` is the setting in the Telegram plugin for Claude Code that controls direct messages from senders who are not on the allowlist. It takes three values. `pairing`, the default, replies with a pairing code and drops the message. `allowlist` drops the message silently with no reply, which is useful if the bot's username is guessable and pairing replies would attract spam. `disabled` drops everything, including allowlisted users and groups. The value is set with `/telegram:access policy <value>`:

```
/telegram:access policy allowlist
```